**If I switch on the Compliance API today, can I get last month's activity events?**

*We've been using Claude Models on Google Cloud (Anthropic managed) for a while with the Compliance API off. I thought the events were stored anyway and the switch just exposed them.*

Those events are unavailable. While the Compliance API is off, it doesn't record activity events at all, and you can't recover them later. Turning it on doesn't backfill the period when it was off, so enable it before the activity that you want recorded takes place.

To change the setting for the Anthropic organization created during your Google Cloud setup:

1. Open the Claude Console.
2. Go to the Compliance page at `platform.claude.com/data-controls/compliance`.
3. Use the **Compliance API** toggle.